An operations lead at a catering company asks what the scheduling agent has been writing down between jobs. The developer wants a quick script that prints an inventory.

The agent's notes are in a Claude Managed Agents memory store (beta), a persistent collection of text documents in which each memory is addressed by a path. The Python SDK lists them:

```python
page = client.beta.memory_stores.memories.list(
    store.id,
    path_prefix="/",
)
for item in page.data:
    print(item.type, item.path)
```

The first argument is the store's ID, and `path_prefix="/"` starts from the root of the store. Every item in `page.data` has a `type` and a `path`. Results arrive in a stable order defined by the server, so if the lead wants the printout arranged some particular way, the script can sort the items itself.